**Which clicks get me to the prefilled setup file for an EFS bucket that my script already registered with the Admin API?**

This step happens in the Claude Console and takes an Organization Admin. For Enterprise Frontier Safeguards (EFS, in beta) customer-owned storage on Amazon S3:

1. Open the [Data retention](https://platform.claude.com/data-controls/retention) page.
2. Select **Organization** at the top.
3. Click **Finish setup** beside the bucket you registered.
4. Stop at **Create in AWS**, where the file and its commands appear with your values filled in.

You can run that file to create the resources. You're also free to create the same resources some other way, provided they match what the file defines.